Priya runs platform networking at a logistics company. All outbound traffic to model providers goes through an internal proxy that decides where to route a request, and whom to charge for it, by reading a header. Her developers sign in through a Claude apps gateway, and she was about to write a small shim service just to stamp that header on.

She doesn't need the shim. In `gateway.yaml`, the file that configures the Claude apps gateway, each upstream (a model provider the gateway sends inference to) accepts a `headers:` map. The gateway adds those fixed headers to the requests it sends to that one upstream, and other upstreams are unaffected.

Two conditions apply. Every gateway replica must run Claude Code v2.1.277 or later. The provider receives the headers as well, so her proxy has to remove any header she doesn't want passed along.